**I keep seeing "evals" in the AI-native SDLC getting-started article on claude.com. Do I have to buy or invent these from scratch?**

No, the advice is to look for them in your own repos. "The path to an AI-native SDLC: where and how to start" (December 17, 2026) defines evals as test cases that define correct results for your team. Building a small set of them is part of Step 1, where engineering, security, product and release agree on overall targets for the software development lifecycle. Your existing history, such as past incidents and review comments that found real problems, supplies the raw material for those test cases.